**My identity provider hands out access tokens that are just random strings, not JWTs. How is my MCP server supposed to check those?**

Those are opaque tokens. A Model Context Protocol (MCP) server should validate them with the SDK or validation API of the authorization server that issued them, if that authorization server has one. The authorization server is the party that authenticates users and issues tokens, while your MCP server acts as an OAuth resource server that validates tokens and doesn't issue them.

Also look for token introspection, which RFC 7662 defines. An authorization server that supports introspection lists the endpoint in its metadata under the field `introspection_endpoint`. Open the metadata and look for that field to see where your MCP server sends tokens to be checked.